What a data split is used for decides what kind of split it is. If a team cutting the cost of a Claude app looks at one split's score every round to choose the winning candidate, that split is a selection set, whatever its label says, "test" included. The number reported at the end should come from confirm runs registered in advance, and the team should anticipate a drop known as train-to-holdout shrinkage.